An agent asked to attach a document to a web form needs the upload action of Claude's browser use tool, and by default that action is off. The same holds for `read_console` and `read_network`. Confirm first that your application's executor implements the action and that the task really calls for it. If both are true, add the member's name, here `file_upload`, to the `configs` map of the Claude API `tools` entry:

```json
{
  "type": "browser_toolset_20260801",
  "configs": {"file_upload": {"enabled": true}}
}
```